`group_by[]` is an optional query parameter of the Claude API's beta Get Artifact Activity endpoint, `GET /v1/organizations/analytics/artifacts`. It breaks results out by `product`, `user_id` and/or `rbac_group_id`, with at most 100 entries. Grouping by `rbac_group_id` attributes a user to every RBAC group that they held at any point during the requested UTC day, so the grouped rows are not an exclusive partition.

```bash
curl -G https://api.anthropic.com/v1/organizations/analytics/artifacts \
    -H "Authorization: Bearer $ANTHROPIC_API_KEY" \
    -d 'date=2026-09-01' \
    -d 'group_by[]=rbac_group_id' \
    -d 'group_by[]=product'
```